An operations manager has Claude assemble a stock report every night, and he assumes that if something needs permission, a prompt will be waiting in the morning. On an LLM gateway, Claude Desktop won't handle it that way once Claude Code's built-in safety check ends for all organizations on February 16, 2027.

In Auto mode, the model provider reviews Claude's actions. After that date, when a task, or a scheduled task in either tab, would have switched to the built-in check, Claude Desktop 19.9903.1 or later refuses actions that need a review and asks no one for approval. In a task, the refused actions include every shell command in Auto mode. If Claude keeps trying actions that need a review, the task's turn or the scheduled task's run stops. Sessions that get the provider's verdicts work as before, so he should have the gateway tested beforehand.